# Worked example: bringing an existing skill under Terraform

Suppose a team already has a Claude skill, meaning a directory of files with `SKILL.md` at its root, and wants to manage it as code. The Anthropic Terraform provider (repository anthropics/terraform-provider-anthropic) offers `anthropic_beta_skill` for this, the beta counterpart of its `anthropic_skill` resource.

**Importing.** The skill is adopted by its skill ID with the `terraform import` command. For a resource labelled `example_beta_skill`, the command is:

```shell
terraform import anthropic_beta_skill.example_beta_skill '<skill_id>'
```

The team substitutes the real ID for `<skill_id>`.

**Reading the result.** The resource exposes seven read-only attributes:

- `id` is the skill's unique identifier.
- `created_at` records when the skill was created.
- `updated_at` records when the skill's latest version was last updated.
- `latest_version_id` is the ID of the newest version.
- `source` says where the skill comes from, and it reads `custom` for a skill that Terraform manages.
- `source_sha256` maps each file's `path` to its SHA-256, for files uploaded from disk through a `file` block's `source` attribute.
- `type` is the object type.

**A colleague publishes by other means.** Later, someone on the team publishes a version of the same skill without going through Terraform. On the next apply, `anthropic_beta_skill` publishes the files declared in the configuration again. A new version contains only the declared files, so anything the colleague added appears in it only if it has also been declared in a `file` block of the resource.